On Windows, the certificates that signed Claude Desktop get checked for revocation at moments such as the install of the `.msix` package. The check can happen with the app closed too, because the Windows service of Claude Desktop has Windows perform it. Windows sends the question to DigiCert. Administrators of Claude Desktop on third-party (3P) should therefore, where they can, open HTTP port 80 to `crl3.digicert.com`, `crl4.digicert.com`, and `ocsp.digicert.com`.